**What collector events should lack under the HIPAA configuration**

Prompt text, model responses, and tool inputs are the three things that should be absent from the events a collector receives once the HIPAA configuration (unified or earlier) is applied. An administrator tests this by starting a Cowork task in Claude Desktop on a managed computer and then reading the events that arrive. The step applies only to organizations that have set up Cowork monitoring, the feature that delivers those events to the collector.